**Why does archiving my issuer return 400?**

*I'm authenticated with an `org:admin` OAuth token and the ID is right, but `POST /v1/organizations/federation_issuers/{federation_issuer_id}/archive` comes back with a 400. What gives?*

Check whether a federation rule still points at that issuer. The Claude API's Archive Federation Issuer endpoint rejects the request with HTTP 400 when any live federation rule, meaning one that has not been archived, still references the issuer (the registered external OIDC identity provider). A single live rule is enough to block it, while rules that are already archived don't count.

To clear the block, archive those rules first, or recreate them against another issuer. A rule's issuer cannot be changed, so editing the rule to point elsewhere isn't an option. Retry the archive call once no live rule references the issuer.